To drive Claude Code from a TypeScript application, a developer first adds Anthropic's TypeScript Agent SDK to the project's dependencies. The install goes through npm, under the `@anthropic-ai` scope, and the command to run is `npm install @anthropic-ai/claude-agent-sdk`. After that, application code imports functions such as `query()` from the same package name:

```typescript
import { query } from "@anthropic-ai/claude-agent-sdk";
```